Whenever something about a stored payroll-provider login changes, a staffing agency's backend removes the entry and adds a new one. The developer of its timesheet agent would prefer to look up the existing entry and change it directly.

Claude Managed Agents (beta) supports that. The entry is a credential, an individual secret inside a vault that Anthropic manages on the developer's behalf. One path covers reading and changing it:

```
GET  /v1/vaults/{vault_id}/credentials/{credential_id}    GetCredential
POST /v1/vaults/{vault_id}/credentials/{credential_id}    UpdateCredential
```

GetCredential returns the credential's metadata, which helps confirm that the backend has the right entry. UpdateCredential updates the credential, and it uses `POST`. In Python or TypeScript the methods are `client.beta.vaults.credentials.retrieve` and `client.beta.vaults.credentials.update`; direct HTTP calls must send `anthropic-beta: managed-agents-2026-04-01`.